**My manager just said "put together something for next week" and I have no idea where to begin. Can the Presentations & Slides Design - Automations.app plugin help before I've made any slides?**

The presentation-brief skill is meant for that stage. According to the Claude marketplace listing for Presentations & Slides Design - Automations.app, presentation-brief takes a rough presentation request and turns it into a decision-ready brief. The brief covers six items: the audience, the purpose, the context, the deck type, the output format and the scope. A brief is also one of the inputs named for another skill in the same plugin, presentation-story-architecture, which builds a slide narrative and outline from authorized notes, research or a brief.